**When to pause sending to a failing customer**

Ravi's MCP server stopped delivering to any callback URL that failed five times in a row. A customer who gets a few events a day was cut off, and so was a busy one whose endpoint restarted briefly. The Model Context Protocol Events Extension (SEP-3415, created 2026-10-05, status Final) offers a better rule.

A server MAY suspend webhook delivery after repeated failures, at a threshold that the server defines, and a suspended subscription shows `deliveryStatus.active: false`. The implementation guidance is to base the decision on a sustained failure rate over a meaningful sample and not on a fixed count. The example given is a failure rate above 95% over a rolling 60-minute window, with a minimum of 100 delivery attempts.

With that rule, a short blip does not suspend a healthy subscription, and a handful of failures does not suspend a low-traffic one.